# Phrasebook: translating Claude Enterprise report requests into Usage and Cost Analytics API requests

A Claude Enterprise organization that calls the legacy reports (`usage_report`, `cost_report`, `user_usage_report`, `user_cost_report` under `/v1/organizations/analytics/`) can rewrite its requests for `/analytics/usage` and `/analytics/cost`, the two endpoints of the beta Usage and Cost Analytics API. Most filter and dimension names and values mean the same thing on both sides. The entries below cover the ones that need translating.

| To say | Legacy reports | Usage and Cost Analytics API |
| --- | --- | --- |
| "Only these people" | `user_ids[]` | `actor_ids[]`, with the same tagged `user_...` IDs |
| "Claude Tag usage" | `product: "claude-tag"` | `product: "claude_tag"` |
| "Daily, please" | `bucket_width`, which is `1d` by default on `usage_report` and `cost_report` | `time_bucket_width` with the same values, optional |
| "This many per page" | `limit` counts buckets on `usage_report` and `cost_report` | `limit` counts rows |
| "One row per user" | `user_usage_report` or `user_cost_report` | `group_by[]=actor&actor_types[]=user_actor` |

**False friends.** Three phrases look familiar and behave differently.

- `group_by[]=actor` alone doesn't mean "per user". An actor is the identity behind a request, so the result also has rows for non-user identities and an `actor: null` row for unattributed usage. The `actor_types[]=user_actor` filter narrows it to users.
- `models[]` accepts a name that it doesn't recognize. The legacy reports answered with a 400 error, and the new endpoints treat the name as matching nothing.
- `products[]` takes `claude-tag` or `claude_tag`, so an old filter keeps working. Code that compares the returned `product` value has to expect the underscore.

**No translation needed.** The cursor rules for paging and the organization-level rate limit are the same as before.